**On-call runbook: a thinking-related 400 from the Claude API**

Use this sequence when a service that has thinking enabled (Claude reasoning before it answers) begins to fail.

1. **Capture evidence.** Record the response's `request-id` header and the complete error message. Support needs both if you escalate.

2. **Classify the failure.** The following problems all arrive as 400 `invalid_request_error` responses: modified thinking blocks, a signature that is invalid or missing, a thinking block inside a `user` message, `cache_control` on a thinking block, a request whose final block is thinking, adaptive thinking on a model without it, `budget_tokens` combined with adaptive thinking, and a `display` value that isn't accepted. Since status and type match across the group, the message text identifies the cause.

3. **If a deploy changed the model,** query the Models API and inspect `capabilities.thinking.types`, which lists the thinking types that the model accepts. The message `adaptive thinking is not supported on this model` means the model offers only extended thinking, which is deprecated. Extended thinking restores service for now, and the lasting fix is a model that has adaptive thinking.

4. **If the message includes `The block is bound to a different conversation`,** check whether the agent uses async tool calls together with compaction at a token threshold. One cause is an async call that was still running when compaction happened and that your code afterward edited or deleted. Keep that call and its most recent result unchanged in `messages` (the field is `Messages` in the C# and Go SDKs), and deliver later results in new blocks. Other causes exist.

5. **Escalate** with the items from step 1, sending the error message in full.